**Helm rolled out a fresh pod for our Claude Enterprise MCP tunnel, and I can't find why it's failing at startup. Which container should I be reading?**

Read the `check` container. On Helm, a new MCP tunnel pod logs its startup errors there.

The proxy's log is where proxy errors such as `no route for host`, `refused inner TLS handshake` and `connection from a non-loopback address` show up, so keep both places in mind when you investigate a pod that just started.

Once you've found the cause and edited a setting, there is one more step: apply the change to the install. Installs managed with Argo CD or `kubectl apply` (including Kustomize) follow the Helm instructions wherever the tool has none of its own.